Leading a Working Group or Interest Group in the Model Context Protocol (MCP) project is open only to people who hold Member status on the contributor ladder. The link also runs the other way, since participating in such a group counts toward moving up the ladder. Two companion documents create this overlap: how the groups operate is defined in SEP-2149, "MCP Group Governance and Charter Template", and the ladder itself comes from SEP-2148, "MCP Contributor Ladder", created on 2026-01-15.